**Q: Honestly, two sockets feels like extra work. Why doesn't Zoom RTMS just put control messages and media on the same connection?**

The Zoom plugin's RTMS reference in anthropics/knowledge-work-plugins gives four reasons for splitting the signaling WebSocket from the media WebSocket. The first is separation of concerns: control logic doesn't interfere with media streaming. The second is independent scaling, since signaling servers and media servers scale differently. The third is fault isolation: reconnecting the media side doesn't require authenticating again. The fourth is support for split mode, the arrangement in which each media type can have a connection of its own.